A researcher who wants the details of one grant without losing the overall picture has two routes in a Claude.ai chat where Claude has charted the funding options. One is to write a follow-up message, for instance asking Claude to open up the NSF CAREER dot and cover its deadline, its page limits and what makes an application competitive. The other is to click the dot itself, which keeps the chart in place and opens the grant's full profile underneath.